**Q: I'm charting our Claude Enterprise token usage day by day. If nobody used anything on a Sunday, does that day just vanish from the usage report so that I have to fill in the gap myself?**

No, the quiet day is still there. In the response of the legacy endpoint `GET /v1/organizations/analytics/usage_report`, `data` is an array of time buckets sorted oldest first, with one bucket for every `bucket_width` interval (`1d`, `1h` or `1m`). An interval with no data keeps its bucket and has an empty `results` list. Each bucket carries two RFC 3339 timestamps: `starting_at`, which is inclusive, and `ending_at`, which is exclusive. A page holds at most `limit` buckets, so a long range can span several pages. The endpoint needs a Claude Enterprise plan and an API key with the `read:analytics` scope.